**Claude Code skill won't fire. How do I debug it?**

Two tools are meant for this: the skills validator and the `claude --debug` command.

```
claude --debug
```

With them you can diagnose four kinds of trouble in a Claude Code skill (guidance written in a SKILL.md file): triggering issues, loading issues, priority conflicts, and runtime issues. A skill that isn't firing on a request sounds like a triggering or loading issue, and both are on that list. If you want guided practice, the Claude Academy course "Introduction to agent skills" teaches how to diagnose all four categories using the validator and `claude --debug`.